A wine importer generates tasting notes for its catalogue overnight from a Java service. Ten minutes after submitting a large job, the developer notices that the prompt names the wrong vintage year and wants to stop the job before more of it runs.

The job is a Message Batch, a group of Messages API requests that Claude Platform processes asynchronously at 50% of standard prices. The Claude Java SDK has a call for this case: `client.messages().batches().cancel(...)`. It takes the ID of the batch and returns a `MessageBatch` object.

```java
MessageBatch canceled = client.messages().batches().cancel(batch.id());
```

Here `batch` is the `MessageBatch` that came back from `client.messages().batches().create(...)`. When the results are read later, a canceled request can be recognized through `response.result().canceled()`, with `response.customId()` telling which catalogue entry it belongs to.